Reading an audit of his company's gateway, a security analyst wonders whether the totals include code that merely looks reachable but could not be followed all the way from an entry point. If they did, the numbers he passes to management would mix proof with suspicion.

Stage 1 (Default Attack Surface Reduction) of the attack-surface-analysis skill, part of the Claude Security plugin for Claude Code, excludes such cases. A candidate there is code that is reachable in the default configuration but unused by default functionality, and its reachability has to be proven by tracing the actual code path. When the trace cannot be completed, the instructions have Claude mark the candidate unproven and keep it out of every claim and count. The report then names what blocked the trace, so the analyst can see why the item stayed unproven.